**An older runbook of ours says to tick `read:compliance_org_settings` when making a Compliance API key. I can't find that option. Did it move?**

That scope is retired. It authorizes no request, and you cannot select or grant it when you create a key, which is why the option is missing. Update the runbook to say `read:compliance_org_data`. The settings endpoint, `GET /v1/compliance/organizations/{organization_id}/settings`, requires that scope, the same one that the other organization endpoints use. The endpoint's 403 message also lists `read:org_audit`, the read-only audit scope, as accepted:

```text
Missing required scopes. Got: ['read:compliance_org_settings'] Needed one of: ['read:compliance_org_data', 'read:org_audit']
```